Fatima leads internal tooling at a university. Her team has put several Claude add-ons and integrations in front of staff, and so far a feedback form is her only signal of which ones see activity.

Four beta analytics methods in the Anthropic Python SDK list that activity, one each for connectors, plugins, skills and artifacts. With `client` as the SDK client and `params` as the request parameters:

```python
analytics = client.beta.organization.analytics
connectors = analytics.connectors.list(**params)
plugins = analytics.plugins.list(**params)
skills = analytics.skills.list(**params)
artifacts = analytics.artifacts.list(**params)
```

Each sends a GET request and returns a `SyncPageCursor`, a page object holding one item type:

- /v1/organizations/analytics/connectors gives `BetaAnalyticsConnectorActivity`.
- /v1/organizations/analytics/plugins gives `BetaAnalyticsPluginActivity`.
- /v1/organizations/analytics/skills gives `BetaAnalyticsSkillActivity`.
- /v1/organizations/analytics/artifacts gives `BetaAnalyticsArtifactActivity`.

Fatima calls all four because each kind has its own resource.